**Which numbers does Anthropic's equity research initiation template use to show whether a company's customers are worth what they cost?**

They appear under a heading called Customer Economics, within the Customers & Distribution section of the initiating-coverage skill's report template in the anthropics/financial-services repository. Four metrics are listed. The first is the LTV/CAC ratio, which compares a customer's lifetime value with the cost of acquiring that customer. The other three are net retention rate, churn rates and expansion rates.